`activeSessions` is the JavaScript Map that the Zoom plugin's RTMS lifecycle document (anthropics/knowledge-work-plugins repository) uses to track Zoom RTMS media streams. Its keys are `rtms_stream_id` values. When an RTMS started event arrives for a stream already in the Map, the handler logs a message and returns. A new stream is recorded first, and only then is `connectToRTMS(payload)` called.

```javascript
const activeSessions = new Map();

function handleRTMSStarted(payload) {
  const streamId = payload.rtms_stream_id;

  if (activeSessions.has(streamId)) {
    console.log('Already connected to this stream, ignoring');
    return;
  }

  activeSessions.set(streamId, {
    startTime: Date.now(),
    idValue: payload.meeting_uuid || payload.session_id
  });

  connectToRTMS(payload);
}
```

The stop handler later clears the entry with `activeSessions.delete(streamId)`.